# Troubleshooting: mcpdo connects with the wrong credentials

**Symptom.** `mcpdo connect my-server` succeeds with no sign-in prompt, but the server behaves as though a different account or scope is in use.

**Likely cause.** The experimental `mcpdo` client shares `oauth.json` and the secret store with the other MCP Inspector clients, so a token obtained in one of them is reused silently. OAuth also happens only at connect time in `mcpdo`; mid-session step-up belongs to the one-shot CLI (`mcp-inspector --cli`).

**1. Find the credential.** `mcpdo auth/list` prints what is stored, labels each credential with the catalog or connection names it is "known as", and marks it `● live` if an open connection holds it.

**2. Inspect it.** `mcpdo auth/show my-server` describes the access token without revealing it. A JWT is decoded into issuer, audience, subject, client, scopes, issued-at and expiry relative to now, but its signature is not verified. An opaque token shows only the `scope` and `expires_in` from the token response.

**3. Sign in again.** Pick the command that suits the situation:

```bash
mcpdo connect my-server --relogin          # -r; HTTP/SSE only
mcpdo disconnect my-server --clear-auth    # -c
mcpdo auth/clear my-server                 # store URL or friendly name
```

`--relogin` wipes the server's tokens before connecting, giving a fresh sign-in if the server requires auth. `--clear-auth` closes the connection and removes its tokens so the next `connect` starts fresh. `auth/clear --all --yes` removes every stored credential.

**4. Trace the flow.** Adding `--oauth-debug` to `connect` prints each OAuth step to stderr in the CLI's `[oauth]` format, with tokens, codes and secrets redacted. It covers `connect` only, so a later refresh by the daemon is not traced. The sign-in runs in the foreground before the daemon dials and blocks even without a TTY.